**A conversation about writing a client for Claude Managed Agents async tools**

**Priya:** Our deploy agent is moving to async tools, the Managed Agents beta. I'm writing the client. Does the agent still call our deploy tool?

**Tomás:** Not directly. In a session with async tools, it writes a short script that makes the call, and Anthropic's servers run the script. That covers built-in, MCP and custom tools alike.

**Priya:** So who receives the deploy result?

**Tomás:** The script that made the call. The script does the waiting, which is why the conversation can go on while the tool runs. The agent reads whatever the script outputs.

**Priya:** Then I need to parse script events.

**Tomás:** There aren't any. Neither the script nor its output appears in an event. A call that runs emits the same types of events as in any other session.

**Priya:** In that case my old client should work.

**Tomás:** It might need an update. Ordering changes, because the agent's other work can emit events between a call and its result. The client also has to answer each call that waits on you at the time that call's event arrives.

**Priya:** What counts as waiting on me?

**Tomás:** A call waits on you while it needs a confirmation or a result from your application. In a self-hosted sandbox, that includes a call that needs one from your worker.

**Priya:** I'll start coding.

**Tomás:** Work out safe use first. That planning belongs before the build, above all when a tool takes a risky step, and a deploy is one, just as a payment is.